**Q: I figured a Claude Code project is just one long conversation, so it eats into my plan about the same as a normal session. True?**

No. A project uses up your plan faster than a single session does. The conversation is only the part you type into: from it, Claude starts a thread for each task, and those threads are sessions of their own that run in parallel.

Projects, in public beta on Pro, Max, Ultra, Team, and Enterprise plans, is worth creating when a goal outlasts one session and keeps producing tasks. For one task that fits in a session, such as fixing a flaky login test, start a cloud session yourself instead of creating a project.